**Replacing the morning re-read of Slack**

If each workday opens with scrolling back through Slack channels, the need recurs daily, and asking for a fresh summary every time repeats the same request. A summary that is already posted before your day begins fits better. Claude Tag provides this as a scheduled daily recap, and a single message to @Claude in the channel is enough to set it up.